Gareth's build bot speaks only the newest protocol versions and goes straight to calling tools on each local server. A colleague connects a years-old server by mistake. Gareth expects an immediate rejection, yet the server accepts the call and runs it.

This is a known hazard in the Model Context Protocol (MCP) stdio transport, specification 2026-07-28. Legacy servers require an `initialize` handshake, but some do not validate that a request arrives after it. An era-ambiguous method such as `tools/call` gives such a server no reason to refuse, so it processes the call under legacy semantics even though the client meant modern, per-request-metadata semantics. Gareth's bot skipped the `server/discover` probe, which a modern-only client does not need but which is RECOMMENDED for this reason. Sending `server/discover` before any `tools/call` turns the mismatch into a deterministic failure.